Once the last evaluation of an outcome is done in Claude Managed Agents, which is in beta, the session still holds that outcome's history and can go two ways. It can carry on as a conversational session, or it can take up another rubric-graded goal. The second path is strictly sequential, because a session cannot work on two outcomes at once. The signal to proceed is the earlier outcome's terminal `span.outcome_evaluation_end` event, and the next goal is then submitted with a new `user.define_outcome` event.